**Same problem, different message per command**

A missing file produces different wording depending on what Claude asked for. For `str_replace`, the message is `"Error: The path {path} does not exist. Please provide a valid path."`, while `insert` uses the shorter `"Error: The path {path} does not exist"`. A handler therefore looks up the documented messages command by command. Developers who have already implemented Claude's text editor tool will find the overall approach familiar, because the memory tool follows similar error-handling patterns.